# Choosing a Claude Tag prompt for a data question

Claude Tag answers data questions in Slack when someone mentions `@Claude`. It offers on-demand warehouse charts, scheduled metric reports and charts drawn from channel history. All three return a chart with a short answer in the thread; they differ in where the data comes from and in whether the answer comes once or on a schedule.

| Situation | Request to make | Data used |
| :- | :- | :- |
| A thread is arguing over something a number would settle | Chart a metric on demand | Data warehouse |
| The team checks the same numbers every morning | Schedule a recurring report | Data warehouse |
| The question is about activity in the channel itself | Chart from Slack alone | Channel history |

A data warehouse here is the database where analytics tables live, such as BigQuery or Snowflake.

**For a debate in progress**, ask once, in the channel where metrics are discussed:

```text
@Claude show signup growth by week for the last quarter, and explain the two dips people were debating above.
```

**For a daily habit**, a single message establishes the recurring post:

```text
@Claude every morning at 8, post yesterday's key metrics as a chart with a two-line summary of anything unusual.
```

**For questions about the channel**, no connection is needed, because the history is itself data. Claude Tag can chart how many requests a triage channel receives, or how long those requests waited before someone first replied.